**Worked example: moving a Console team's laptops to saved API keys**

An administrator manages laptops whose developers use Claude Code with Claude Console billing. She wants Claude Code to stop offering the keyless option, **Sign in with your Console account**. Her earlier attempt set only `forceLoginMethod` to `"console"`, and a developer who retried a failed sign-in could still choose keyless.

She first confirms that every developer has a role that can create API keys, since once the policy lands, a developer lacking one can't sign in to Console at `/login`. She then uses device management tooling to deploy `forceLoginOrgUUID`, set to the Console organization ID, in managed settings. The keyless option disappears from the login screen. Profiles remain usable, whether existing or newly made with `ant auth login`.

Three laptops need cleanup:

- **Ana signed in without a key.** She logs out in her shell, then logs in to Console again, which creates the key.
- **Ben has a profile from `ant auth login`.** He logs out with the `ant` command instead, then logs in to Console.

```bash
claude auth logout   # Ana: keyless sign-in
ant auth logout      # Ben: ant auth login profile
```

Both log out first because Claude Code refuses the session if a profile and an API key sit on the machine together.

- **Chen authenticates through an `apiKeyHelper` supplied by managed settings.** His sessions are refused anyway, as they would be with `ANTHROPIC_API_KEY` or `ANTHROPIC_AUTH_TOKEN`, because organization membership can't be verified for such a credential. The administrator removes the helper, and Chen runs `/login` to create a saved API key.